**An unfamiliar value in a settings dashboard**

Hannah built an internal PHP page that shows how each of her organization's Workspaces is configured, with a friendly label beside every setting. Her label table has no entry for a storage setting whose value is simply "none", and she wonders whether it means the setting is empty.

It is a real option. Version 1.23.0 of the Anthropic PHP SDK (2026-12-18) added the value `none` to a Workspace's `safeguards_storage` setting, and that value is for zero data retention. Hannah upgrades to 1.23.0 or later so that the SDK includes it, then adds a row to her table that labels `safeguards_storage` = `none` as zero data retention. Any code of hers that branches on `safeguards_storage` should treat `none` as a value of its own.